**Here's a puzzle. To keep a long agent session small, my code drops the first twenty messages and sends the remaining turns to Claude Opus 5.5 byte for byte, thinking included. I touched nothing in those turns, so why a 400?**

The turns are intact, but what came before them isn't. Claude Opus 5.5 is a model with preserved thinking, and the Claude API's prefix check tests whether the conversation ahead of a thinking block is still what it was. After your cut, the messages that the kept thinking followed are gone, so that thinking fails the check. Swapping the older turns for a summary your code wrote has the same effect. Either remove the thinking from the kept turns or send `"drop_block"`.